**Q: I ran my eval twice on the Claude API with the same model and effort setting and got two different scores. Did I break something?**

Probably not. Both the pass rate and the specific items an agent gets wrong vary from trial to trial, even when the configuration is identical. That's why each model and effort combination should get multiple trials before you compare them. The Claude Cookbook cost optimization guide (August 9, 2026) shows the effect on a ten-claim insurance eval. Sonnet at low effort missed CLM-010 in one trial, then CLM-008 and CLM-009 in the next, scoring 9/10 and 8/10. Haiku went from 7/10 to 4/10 with nothing changed. Judged on one run each, either configuration could have looked better or worse than it was.